When you need Claude to read a page in Slack and the link won't open, there is a workaround for now and a fix for later. The workaround is asking for a web search for that page. The fix belongs to your Claude admin, who needs the link from you and can allow the website. Try again after that; should the same thread keep failing, open a new one. These steps apply to the Claude Tag replies saying a website isn't allowed, a request was blocked, or it has no internet access.